**Q: My network is flaky. If an MCP request that starts a long-running task times out and I send it again, won't I end up with two copies running?**

Not under the design in SEP-1686, the Model Context Protocol tasks proposal created 2025-10-20 and now kept as a historical record of the experimental feature in the `2025-11-25` specification. There the client generates the task ID, and the primary benefit is idempotent task creation.

After a timeout, or after a connection drops before the response arrives, the client can reconnect and resend the task-augmented request (a normal request carrying task metadata) with the same ID. The server validates that task IDs are unique. If it already has that ID, it returns an error instead of creating a second task, and that error confirms the first attempt created the task.